The comps-analysis skill in Anthropic's financial-services repository favors transparency over complexity when Claude builds a comparable company analysis, and by that it means "Simple formulas everyone understands". A second principle, "Document your choices", tells Claude to explain in a notes section which metrics were chosen and why. The skill's output checklist adds a check before delivery that the notes section documents both sources and methodology.